**Q: If Claude answers from the web through the Anthropic API, how can my users tell where the information came from?**

They can follow the citations. According to Anthropic, every web-sourced response from the Anthropic API's web search tool includes citations to source materials, which enables users to verify the information directly. Anthropic made this statement in its May 7, 2025 launch announcement, when the tool was available for Claude 3.7 Sonnet, the upgraded Claude 3.5 Sonnet, and Claude 3.5 Haiku. The company called the citations "particularly valuable for sensitive use cases that require accuracy and accountability."